**Can a hook approve something my deny rules block?**

*I wrote a plugin with a hook that always returns "allow", but Claude Code still refuses a command that's on the deny list in my settings. Is my hook broken?*

Your hook is probably working. In Claude Code, a hook's `"allow"` decision doesn't bypass deny rules from settings. The limit applies whether the hook is defined in a settings file or in a plugin's `hooks/hooks.json`: hooks from those places can't loosen restrictions past what the permission rules allow. Moving the same hook from the plugin into `~/.claude/settings.json` therefore won't change the result, because a matching deny rule still holds over the hook's approval.